A developer at an ice-rink booking company is jotting down pass criteria for a teammate who will repeat his local setup. "Logs look fine" is too vague; he wants numbers.

He set up the MCP tunnels quickstart on Claude Platform (research preview), where a proxy and `cloudflared` let Claude reach a private MCP server. After `docker compose up -d`, the numbers are one and four:

```bash
docker compose logs mcp-proxy | grep "route configured"
docker compose logs cloudflared | grep "Registered tunnel connection"
```

The first command should print a single `route configured` line, for the `echo` route that points to the sample server. The second should print four `Registered tunnel connection` lines. On Windows PowerShell, `Select-String` takes the place of `grep`. The containers need a few seconds to start, so an empty result means rerunning the commands.